The Eksplane plugin in the Claude marketplace contains six skills for the Eksplane AWS/EKS platform. Their names are `add-environment`, `deploy`, `onboard-app`, `review-plan`, `setup` and `try-it`. Between them they handle adding environments, shipping releases, preparing applications, reviewing Terraform plans, installing the platform and running it without an AWS account.